**Q: `gateway_token` is already set in our manifest. I believe my bootstrap endpoint doesn't have to return it again for `{{gateway_token}}` to work. Correct?**

Correct. The Claude Office add-in resolves `{{key}}` templates against a merged config chain with three layers: manifest params first, then extension attrs (flat per-user strings), then the bootstrap response. Each layer overrides the one before it.

Because of that merge, `{{gateway_token}}` resolves whenever `gateway_token` is set in the manifest, in an attr, or elsewhere in the bootstrap response. Your endpoint has no need to echo a value back just so a template can see it. Templates expand only in the `url` and `headers` values of an `mcp_servers` entry, according to the claude-for-msft-365-install bootstrap guide.